An empty bucket has two possible readings in the Enterprise Frontier Safeguards (EFS) beta. Within a few hours of selecting a customer-owned Amazon S3 bucket for a workspace, the selection might simply not be in effect yet. Missing objects can also be the sign of a failure. The status display isn't sufficient on its own, and a failure email isn't something to wait for. The recommended check is to send requests and confirm that fresh objects land under `slab/` or `safeguards-data/slab/`.